Nadia is a web developer who was asked to help with a misbehaving Claude Office add-in. Out of habit she presses F12 in Excel to see which requests are failing, and no console opens.

The debug command of Anthropic's claude-for-msft-365-install plugin gives the reason: the add-in runs in an embedded WebView, a browser component inside the Office app, with no address bar and no built-in F12. To see JS errors, the network tab or the add-in's debug logs, Nadia has to attach the host operating system's browser devtools.

Each OS has its own recipe. On macOS it is Safari Web Inspector, which needs three settings enabled first. On Windows it is Edge DevTools, and in the common WebView2 case she right-clicks inside the task pane and chooses **Inspect**.